**Q: I'm new to the anthropics/anthropic-sdk-php repository and found a file called REVIEW.md. What is it for, and can I add a rule to it?**

REVIEW.md holds the code review instructions for the Anthropic SDK for PHP. It sorts issues into two groups: those a reviewer should report as "Important" alongside functional bugs, and those a reviewer should not report at all.

You can add a rule, but only in one place. The generator writes most of the file. Rules for reviewing the repository's hand-written code go in the part headed "This repository's own rules", which has its own lists of what to report and what to skip. A change anywhere else in REVIEW.md belongs in the generator.